**`always_ask`: three situations that call for it**

`always_ask` is one of the `permission_policy` values for a custom tool in Claude Managed Agents, meaning a tool that your application executes. It is recommended when a person must approve the call, when you can't undo what the tool does, or when relayed end-user text alone should not make the tool run.

```json
{
  "type": "custom",
  "name": "send_payment",
  "description": "Send a payment for an invoice. Cannot be reversed.",
  "input_schema": {
    "type": "object",
    "properties": { "invoice_id": { "type": "string" } },
    "required": ["invoice_id"]
  },
  "permission_policy": { "type": "always_ask" }
}
```